It is ten past five, and Chloe has to collect her son from football practice. Claude Code is halfway through a migration on her office computer, and she does not want the work to stall until she gets back to her keyboard.

Remote Control is the Claude Code feature for this moment. Claude Code sessions are not tied to a single surface, meaning the terminal, IDE, desktop app, or web interface where they started. With Remote Control, Chloe can step away from her desk and continue the local session from her phone while she waits at the pitch. Any browser works as well, so she could also carry on from a different computer later that evening.